**Three questions or eighty: one lead, two delegation routes**

A market-research lead built on Claude Managed Agents (beta) has a low-cost worker agent named "Web researcher". The lead's `system` prompt selects a delegation mechanism according to how much work arrives:

> Delegate each independent, reading-heavy question to Web researcher, one self-contained task per spawn, several in parallel. When there are more questions than a few spawns can cover, start a workflow run that gives each to Web researcher.

**A small request.** A user asks how three vendors price their plans. Three independent questions fit within a few spawns, so the prompt calls for subagent threads: one Web researcher spawn per vendor, each with a self-contained task, running in parallel.

**A large request.** Another user asks the same about eighty vendors. A few spawns cannot cover that many questions, so the prompt calls for a workflow run, the mechanism that handles work with many pieces better than a roster. The run gives each vendor's question to Web researcher.

**The configuration behind both routes.** In the Python call that creates the lead, with `worker` being the agent created earlier:

```python
multiagent={
    "type": "multiagent_20261001",
    "subagents": {"type": "enabled",
                  "predefined_agents": [worker.id, {"type": "self"}],
                  "inline_agents": {"type": "disabled"}},
    "workflows": {"type": "enabled",
                  "predefined_agents": [worker.id],
                  "inline_agents": {"type": "disabled"}},
}
```

The small request relies on the `subagents` entry, which allows the named worker or a copy of the lead as threads and disables inline agents. The large request relies on the `workflows` entry. Its list holds the worker's ID alone, without `{"type": "self"}`, and this routes workflow-run work to the cheaper worker.